**How big a thinking budget for Sonnet 4.6?**

*First project with Claude! A tutorial told me to pick a `budget_tokens` number so the model can reason before answering. What's sensible for Sonnet 4.6?*

Skip the number, because that tutorial shows the form for older models. On the Claude API, the setting to use for Fable, Mythos 5/5.1/5.2, Opus 4.6+ and Sonnet 4.6+ is adaptive thinking, and Sonnet 4.6 falls in that group. With the TypeScript SDK, add this to your request:

```typescript
thinking: { type: "adaptive" },
```

Models outside that group, the older ones, take `thinking: {type: "enabled", budget_tokens: N}`. Getting this right also helps with upgrades: Claude Opus 5.6, Claude Sonnet 5.6 and Claude Opus 5.5 answer a request containing `budget_tokens` with a 400.